**Forum answer: "Can I get a transparency log proof by activity ID?"**

> We store the activity ID of each Access Transparency event. Which Compliance API call returns the inclusion proof for an ID?

No call does. The transparency log (beta) serves inclusion proofs, which show that an event is part of your organization's log, by position alone. The position is already in your data: the Activity Feed puts it on the event as `transparency_log_leaf_index`. Save that number beside the ID, together with the event bytes, since those are what you check the proof against.

If the event's index is 41, the request is:

```bash
curl --fail-with-body -sS -G \
  "https://api.anthropic.com/v1/compliance/transparency_log/inclusion" \
  --data-urlencode "leaf_index=41" \
  -H "x-api-key: $ANTHROPIC_COMPLIANCE_ACCESS_KEY" \
  -H "anthropic-version: 2026-10-21"
```

Pairing `-G` with `--data-urlencode` makes curl send `leaf_index` in the query string. Use the same key and scope as for the Activity Feed.

> Follow-up: could we just count upward from zero and fetch every proof?

The point at which counting stops would be ambiguous. A `404` from this endpoint reports one thing, that the latest published checkpoint (the log's signed summary of its entries) does not cover the position. It gives no reason.

For an index taken from an event you were served, the gap closes soon, so wait briefly and try again. For a guessed index that the feed never served, nothing guarantees that coverage will come, and retrying may never succeed. Driving requests from real events keeps you in the first case, where a short retry is justified.